Guests of a hotel-booking site complain that the chat helper is sometimes slow. The Rust backend already reports its work to OpenTelemetry, but the calls to Claude do not appear in the traces. As a stopgap, a developer has wrapped each call in a stopwatch and prints the elapsed time to the console.

The Anthropic Rust SDK, which is in beta, can report these calls itself. Its `opentelemetry-0_33` feature adds OpenTelemetry spans, the records that each represent one operation in a trace. It is a Cargo feature, meaning an optional part of the `anthropic` crate, and this command turns it on:

```bash
cargo add anthropic --features opentelemetry-0_33
```

Once it is enabled, the SDK emits one span for each request to the OpenTelemetry tracer provider that the application registers. The entry for `telemetry` in the reference at https://docs.rs/anthropic shows the setup.